**Q: A coworker told me that non-English voice in Claude is only for paying customers, so a Free account wouldn't get it. Is that true?**

Your coworker is mistaken. According to Anthropic's Claude changelog entry of December 17, 2026, voice mode (talking with Claude) and dictation (speaking your prompts) in languages other than English were in beta on all plans. The plans named were Free, Pro, Max, Ultra, Team, and Enterprise, so a Free account was covered alongside the paid individual and organizational tiers. The qualification that did apply was the beta status: as of that date, Anthropic described non-English voice mode and dictation as a beta on every plan, paid or free.